**`client.beta.sessions.threads.retrieve` for an advisor thread (Python)**

`client.beta.sessions.threads.retrieve` fetches one thread of a Claude Managed Agents session (beta) by its id, with the session passed as `session_id`. Called on an advisor thread, which records one consultation with the stronger model in the agent's roster, it exposes the token counts, the list cost amount in cents, the agent type and model, and the status. `client` is an `anthropic.Anthropic()` instance.

```python
BETAS = ["managed-agents-2026-04-01"]
thread = client.beta.sessions.threads.retrieve(thread_id, session_id=session.id, betas=BETAS)
print(thread.usage.input_tokens, thread.usage.output_tokens, thread.usage.list_cost.amount)
print(thread.agent.type, thread.agent.model, thread.status)
```